When someone needs new code written, a bug tracked down, or an unfamiliar piece of code explained, the same AI assistant can help with all three, and it can do so in multiple programming languages. That assistant is Anthropic's Claude. Strong performance on real-world coding tasks underlies this help, and coding ranks as one of the things Claude does best.